Suppose Priya uploads a document to a self-hosted Claude Managed Agents server, and her colleague Tom cannot reach it through the Files API (in preview on self-hosted servers). Tom did not upload the document, and it is not among the files of any session he can read. That outcome is expected if Tom has the `developer` role or the `user` role, both of which are confined to a person's own uploads plus the files of readable sessions.